Developers who need code built, refactored or tested inside a repository are pointed to one surface by Anthropic's Claude product matrix, the table in the Claude Cowork product guide that explains when to use what. A request such as "Refactor this module and run the tests" illustrates the agentic coding involved, which takes place in a terminal or an IDE. The surface that the matrix matches to this work is Claude Code.